Ahmed runs a small band and shared a Claude chat about tour logistics with four bandmates and a booking agent. The band has since parted ways with the agent, and Ahmed wants that one person out.

To take away a single person's access, he clicks "Share" on the chat in claude.ai. If the button isn't there, the arrow next to the chat's title offers "Share session" or "Share chat." Under People with access, he finds the agent and removes them.

When the tour ends and nobody needs the chat, Ahmed can click "Turn off" in the share dialog. That stops sharing entirely, and the link stops working for everyone right away. Deleting the chat ends access too: the shared snapshot, the view-only copy invited people see, is removed and its link no longer works.